A brief's statement of facts, a reserve memo, a settlement memo, deposition prep and witness prep all rest on knowing the order in which facts happened. Assembling that order manually is slow, whereas structured extraction is something AI does well, with one catch: "garbage-in, garbage-out". That reasoning, including the image of the timeline as the spine of every litigation narrative, is the stated purpose of the chronology skill in the litigation-legal plugin of Anthropic's anthropics/claude-for-legal repository.